**The write scope for connector requests**

The write scope for connector requests, held by an Enterprise Admin API key, covers approving requests, denying them, and setting or removing blocks in the Connectors API. That API is in beta for Claude Enterprise and unavailable with HIPAA readiness enabled. Compliance Access Keys can't make any of these writes. Each write lands in the Activity Feed of the key's organization, where the key appears as an `api_actor`. The exception is a write that changes nothing, which records no activity.